Four values appear in `stop_reason.type` on a `session.status_idle` event in Claude Managed Agents:

- `requires_action`: the agent is waiting on a client-side event, such as a tool confirmation or a custom tool result.
- `retries_exhausted`: a terminal failure.
- `end_turn`: normal completion.
- `budget_reached`: the session hit its spend cap and paused.

A client branches on this field to decide whether to answer the agent or leave the stream loop.